One query can take several rounds of tool calls, and the Python client in the 2026-07-28 Model Context Protocol (MCP) client tutorial puts a ceiling on them. Whenever a Messages API response ends with `stop_reason` equal to `tool_use`, signaling that Claude is asking for tools, the client executes them and goes around again. After 10 such rounds it runs no more tools for that query. Changing the limit allows more or fewer rounds per query, and the constant that holds it is `MAX_TOOL_TURNS`.

```python
MAX_TOOL_TURNS = 10

for turn in range(MAX_TOOL_TURNS + 1):
    ...
    if turn == MAX_TOOL_TURNS:
        final_text.append(f"[Stopped after {MAX_TOOL_TURNS} tool-use turns]")
        break
```